Months ago, a DevOps engineer set an environment variable on developer machines so that Code sessions wouldn't send folder paths and user names to Microsoft Foundry:

```
CLAUDE_CODE_AUTO_MODE_SERVER=0
```

He assumes it will keep working, but it has an end date. In Claude Desktop on 3P (Claude Desktop with a third-party inference provider), Auto mode has a safety check review Claude's actions, and each request for the provider's review describes the session. Claude Code's built-in check ends on February 16, 2027, at 10 AM Pacific Time (18:00 UTC). After that, sessions ask the provider for the review even when `CLAUDE_CODE_AUTO_MODE_SERVER` is `0`.

Anyone who relies on the variable to stop Code sessions from sending session details should turn off **Allow Auto mode** (`autoModeEnabled`) before the check ends. Auto mode disappears from the Claude and Code tabs once each user quits and reopens Claude Desktop.